# Worked Example: Three Ways to Test the Verifiers in Verifiable React

Verifiable React, the todo app in `how-we-claude-code/phase-3-verify` of Anthropic's anthropics/cwc-workshops repository, checks each mounted unit (a registered component or feature) with four verifiers that are independent of the components and return structured `Check`s. The `schema` verifier compares props with the unit's Zod schema, `invariants` tests the unit's declared predicates, `dom-contract` confirms that `data-verify-*` attributes are present and self-identifying, and `a11y` looks for named buttons, labeled inputs and alt text on images.

**Baseline.** With the app running, an AI agent or Playwright opens `/verify`, calls `window.__verify.manifest()`, picks a unit, navigates to its route and confirms `window.__verify.current().verdict === 'PASS'`.

**Case 1: a removed attribute.** The app's markup normally carries its state like this:

```html
<section data-verify-unit="TodoApp" data-verify-total="3"
         data-verify-done="1" data-verify-active="2" data-verify-filter="all">
```

Delete `data-verify-total` from `TodoApp.tsx`. The README says that two checks, `dom-contract` and `counts-add-up`, fail with a precise diagnosis, and that the failure is visible in the dashboard, in `bun run verify` and at `window.__verify`.

**Case 2: a planted lie.** The fixture `TodoStats/inconsistent-counts` is a probe, an adversarial edge case, that is designed to fail. It exists to prove that the framework catches lies as well as confirming truths.

**Case 3: hostile input.** The behavioral probe `todos.feature/whitespace-submit` drives the real form with whitespace and then asserts that the count did not change.

**Interpreting a negative result.** The verdict `FAIL` means observed and wrong, whereas `BLOCKED` means that the runner couldn't observe, and the sample keeps the two apart on purpose. In doubtful cases the runner fails, reasoning that a false PASS ships bugs while a false FAIL costs only one more look.